**Q: What signs tell me a Claude task should be split into multiple sequential calls?**

Splitting a task into smaller, sequential requests is called a chaining workflow. With Claude, it is particularly useful in four situations:

- You have a complex task with multiple requirements.
- Claude consistently ignores some constraints in long prompts.
- You need to process or validate outputs between steps.
- You want to keep each interaction focused and manageable.

As an example of the second case, your article prompt may forbid emojis while the results keep including them. A chain handles this by having Claude write the article in one request and revise it in a follow-up request.